An engineer at a surgical device startup expects 60% of control patients and 75% of treated patients to count as successes. He is unsure whether to type 60 or 0.60 when asked.

A success rate is a binary endpoint in the clinical-trial-protocol skill from Anthropic's anthropics/healthcare GitHub repository; the type covers proportions, success rates and response rates. For a binary primary endpoint, Step 4 tells Claude to ask for the expected proportion in the control group and the expected proportion in the treatment group, each as a number from 0 to 1. He should therefore enter 0.60 and 0.75. Claude also asks for the study design, superiority or non-inferiority, with superiority as the default. When Claude runs `scripts/sample_size_calculator.py` with `--type binary`, the control proportion goes to `--p1` and the treatment proportion goes to `--p2`.